A program built on the Claude Agent SDK, or a script that runs Claude Code non-interactively with `-p`, can fail because the API refuses subscription logins for the Claude organization. Claude Code's wording for this failure begins "Your organization has disabled Claude subscription access for Claude Code". In the Agent SDK and in `-p` mode, the error code to look for is `oauth_org_not_allowed`.